**Q: I just cloned Anthropic's commerce-agents repo. We don't call Anthropic directly at my company, so how much rewiring am I in for?**

There is one place to change per runtime path. The code in Claude Commerce Agents calls the Anthropic API by default, and each runtime path has a single spot where a deployment can point it at GCP Vertex AI, AWS Bedrock, Microsoft Foundry, or an in-house gateway instead.

The deployment guide, `docs/deployment.md`, covers both agents in the repository: the shopping agent a business embeds for customers and the merchant agent its staff use for the back office. Its examples use the shopping names. For the merchant role, `MerchantAgent`, `merchant_agent_sdk`, and `merchant-agent/managed-agents/` substitute one for one.